**Remote Control in Claude Code**

Remote Control connects the Claude Code web and mobile interfaces to a session running on your own machine. That session uses your machine's network and files, not a cloud environment. This makes Remote Control the alternative to a cloud session, which runs in a cloud environment that you configure with network access rules, environment variables, network secrets, and a setup script.